# How to find your way around the StockPilot repository

The StockPilot workshop lives in `agent-decomposition/` inside `anthropics/cwc-workshops`. It has you rework an inventory agent on Claude Managed Agents (CMA). These steps show which path serves which purpose.

1. **Read the original.** `agents/before/` holds the agent as inherited, built on the raw Messages API with its 402-line prompt. It is read-only.
2. **Edit your copy.** `agents/starter/` is the working copy, and its `agent.py` is the CMA config that you change.
3. **Know the helpers.** `agents/cma.py` contains the shared CMA helpers `deploy` and `run_session`.
4. **Inspect the legacy tools.** All 12 are in `agents/sandbox_tools.py`, which appears inside the sandbox under a different name, `./tools.py`.
5. **Browse the skills.** `.claude/skills/` has 5 skill files totaling 400 lines. A skill is a set of instructions that the agent reads on demand.
6. **Look at the grading.** `evals/` holds the 12 tasks, their graders and the CLI.
7. **Regenerate data if needed.** The simulated inventory CSVs are in `data/`, and this command rebuilds them:

```bash
uv run seed
```

To push your config, the CSVs, the tool module and the skills, run:

```bash
uv run deploy starter
```

Once deployed, your agent works in a CMA sandbox, an isolated container created per session. It finds the uploaded CSVs at `./data/` and cannot reach your machine. Within the container it has `agent_toolset`, which provides Bash, file reading and writing, and Task.